A Python client on which `client.beta.memory_stores` can't be found is running an SDK that needs upgrading to the latest release. That namespace manages memory stores, the cross-session text storage of Claude Managed Agents, currently in public beta. Once it is available, all calls made under it carry the required beta header without extra code, because the SDK sets it. The header's value is `agent-memory-2026-07-22`.